A support engineer for a Java hotel-concierge chatbot wants to look at the message ID exactly as the Claude API sent it. She has started writing a small JSON parser next to the SDK call to pull out that one property.

No extra parser is needed with the Anthropic Java SDK. A response property has a method with an underscore prefix that gives access to its raw JSON value. The result is a `com.anthropic.core.JsonField`, and for the ID the method is `_id()`:

```java
import com.anthropic.core.JsonField;

JsonField<String> id = client.messages().create(params)._id();
```

From the `JsonField`, she can ask whether the property was absent from the response with `isMissing()`, whether it was literal null with `isNull()`, or what string it holds with `asString()`, which returns an `Optional<String>`.